**Worker fixes: the variable and the `srt` script**

Worker secret fixes in self-hosted Claude Managed Agents have two parts, done in a set order, and both can happen before you upgrade. For a server API key stored in your own worker's environment variable, which agents can read, remove it from the worker, then replace that key and your environment keys. For the `srt` sandboxing script, which could let sandbox code read the environment key, set up the script and its policy again from the new archive's documentation, then replace the environment key.